While rolling back a self-hosted Claude Managed Agents deployment that uses workload authorization grants (beta), two groups of hosts stay out of the old release's configuration: the host of every authorization server and the host of every `wag` vault credential. Startup may fail when some other setting still names them, and the fix is deleting them there plus any emptied entry. The primary places to keep clear are the `mcp` lists and `CMA_MCP__ALLOWED_HOSTNAMES`.